Yuki's data-cleaning tool waits for an interrupted turn to report its result and then checks which messages are still waiting. The answer keeps disagreeing with what was pending when the analyst clicked Stop.

The check runs too late. In the TypeScript Agent SDK, the loop starts the next queued turn immediately, so a queue inspected after the interrupted turn's `SDKResultMessage` has already changed.

The reliable record is the receipt that `interrupt()` resolves with on Claude Code v2.1.205 or later, typed `SDKControlInterruptResponse`. It is a snapshot taken at the moment the interrupt is processed, and on a clean interrupt it arrives before that result message.

```typescript
// q is the Query returned by query()
const receipt = await q.interrupt();
const pending = receipt?.still_queued;
```

Yuki reads the pending message UUIDs from `still_queued` and removes the later queue inspection.